**Questions and answers on Orbit by Postman API and MCP Server**

*What does the plugin's discover component hand back after a search?*

The discover component of the Orbit by Postman API and MCP Server plugin returns API endpoints. According to the plugin's Claude marketplace listing, those endpoints arrive with `evaluateGuide` fields, which show both sides of each API: what it can do and what it can't.

*Does discover stop at search results?*

No. It can also generate an integration task brief, and it does this for the ones the user picks from the results.

*Which search does discover rely on?*

It uses Orbit's search, which the listing calls "agent-friendly."

*Is discover the only thing included in the plugin?*

It is one of two included components. The second is called Orbit, and it connects to mcp.buildwithorbit.ai.

*What does the Verified label on the plugin mean?*

Verified is the plugin's developer tier in the Claude marketplace. Plugins in that tier come from developers whose identity has been verified by Anthropic, and Orbit by Postman API and MCP Server is one of them.

*Under which categories is the plugin listed?*

The Claude marketplace places Orbit by Postman API and MCP Server in two categories. One is Engineering and the other is APIs.